**How do I verify that a C# upgrade to `Anthropic` 13.0.0 is really complete?** Everything installed without complaint, but I've been burned before.

**Answer:** Check the version of each companion package by hand, because a successful install tells you nothing here. Look for `Anthropic.Bedrock`, `Anthropic.Vertex`, `Anthropic.Foundry`, `Anthropic.Aws`, `Anthropic.GoogleCloud` and `Anthropic.Mcp`. Any of them below 1.0.0 will install next to `Anthropic` 13.0.0, yet it can fail once it runs.

Raise each one you use to 1.0.0, the release that needs `Anthropic` 13.0.0, as part of the same upgrade. Then test against Claude API version `2026-10-21`, which 13.0.0 is the first to use. Amazon Bedrock calls to models numbered 4.6 or lower shouldn't be upgraded yet, since that API version is available there only for Claude 4.7 and later.